In self-hosted Claude Managed Agents, `cma-egress` is the proxy known as the egress gateway. You find it in the release archive, and once it runs, it sits between your sandboxes and the internet. The gateway starts out off. Turning it on is a precondition for environment variable credentials, the credentials that give a sandbox only a placeholder for a secret: your server accepts them only while the gateway is on.